**If my son loses an iPhone that Tinyphone manages, Claude can lock it and make it ring, can't it?**

Yes. The `tinyphone-lost-phone` skill in the Tinyphone plugin for Claude covers a lost or stolen iPhone that Tinyphone manages. It lists five actions: locking the phone with a message, making it ring, seeing where it is, unlocking it once it is found, and erasing it. The skill's description covers iPhones under Tinyphone's management. The plugin's listing also says Claude asks you first before it turns on Lost Mode or erases a phone, so Claude checks with you before taking either of those steps.